Combining a prefix test on one JWT claim with a membership test on another fits in a single Common Expression Language (CEL) line in Claude Platform's Workload Identity Federation:

```text
claims.sub.startsWith("repo:acme-corp/") && claims.ref in ["refs/heads/main", "refs/heads/release"]
```

A token passes this check only if the result is `true`. Every value comes from one variable, `claims`, which maps the whole decoded token payload and exposes nested objects as maps inside it; no other variable is available. The line goes in the federation rule's `condition` matcher, which is a security boundary and should be no broader than intended.